From 62.5 to 67.5 to 80.0: those chart-reading scores came from one model at `low`, `medium` and `high` effort, working without an advisor on Claude Managed Agents. The first two date from August 24, 2026, pool two runs each, and include six attempts scored 0 for reaching the 15-minute session cap. The third averages runs of 82, 79 and 79 from October 7, 2026, at the model's default effort. Anthropic recorded them for Claude Fable 5.1 on Surge AI's Chartography benchmark.